**We're about to switch on Security Guidance for our engineering channel in Slack. Does it only look at the finished code, or does it do anything while Claude is still writing?**

It acts during the writing too. Security Guidance is Anthropic's code review plugin for Claude Tag, and once it's on in a channel, Claude receives warnings about risky patterns while it edits files.

Those edit-time warnings are one of two things the plugin does. It also reviews the code changes in the session's repository when Claude commits, pushes, or finishes a reply. Since adding a plugin affects new threads only, start a fresh thread in the channel after you add it; a thread that was already running keeps the plugins it began with.